Tool changes by value, the Claude API beta `inline-tools-2026-09-15` that defines tools inside `role: "system"` messages, come with 400 errors to design around. One concerns names: a `tool_addition` may redefine an existing tool's description or schema, but reusing the name for a different type of tool is rejected. Another concerns deferral: a request in which every tool has `defer_loading: true` is rejected, with a single exception for a request that sends the `inline-tools-2026-09-15` header and also has a `tool_addition` block in `messages`.